**What visibility does a brand-new plugin start with, and do group settings need cleanup?**

*Scripting plugin creation on Claude Enterprise, and we also retire groups fairly often.*

A plugin you create with the Plugins API (`POST /v1/organizations/plugins`) has no installation settings of its own at first. It inherits the default of the marketplace that contains it, and that default is `not_available`, meaning hidden from members, unless someone has set a different one. If a default has been set, the new plugin takes that value, so look at the marketplace's `default_installation_preference` before uploading.

Retired groups need no extra calls from you: deleting a group removes its installation settings from every plugin. Former members then get whatever their other groups' settings or the organization-wide value give them.